**Q: What do the specialist reviewers in Abo Fles actually check?**

The Claude marketplace listing for the Abo Fles plugin describes reviewers on the Verify side (the plugin's checking role), each returning PASS or FAIL with evidence. Three of them, with their tags:

- `abofles-cleancoder` (tag Clean) checks naming, duplication, dead code, function size and module boundaries, with no behaviour changes.
- `abofles-compliance` (tag Compliance) checks PII exposure (personally identifiable information), consent, retention and deletion, audit trail and regulatory text.
- `abofles-data` (tag Data) checks pipelines, metrics, joins, double counting, backfills, freshness and data contracts.

A duplicated function therefore falls under the Clean reviewer, while a double-counted metric falls under the Data reviewer.